The docker-memory demo in Anthropic's claude-quickstarts repository keeps memories apart by running one container per session. A memory store mounts at a fixed path derived from its name, such as `/mnt/memory/user-preferences`, and the agent addresses that exact path. Two sessions sharing a filesystem would therefore read and overwrite each other's directory. A fresh container gives every session its own mount, clean even after a crash.